**Q: I've been treating `input_tokens` as the only input number that matters in Claude Agent SDK usage data. A colleague says that hides what caching saves us. Is she right?**

She is. The Claude Agent SDK caches repeated content automatically, and its usage object has two more fields that you should track separately from `input_tokens`:

- `cache_creation_input_tokens` counts tokens used to create new cache entries. These are charged at a higher rate than standard input tokens.
- `cache_read_input_tokens` counts tokens read from existing cache entries. These are charged at a reduced rate.

Because the three kinds of token are priced differently, recording each one on its own shows how much you spend writing to the cache and how much content is then served from it more cheaply.